**Artifact tool list and dataviz skill in Claude Code 2.1.336**

The Artifact tool's list gained the time you last opened each artifact in Claude Code 2.1.336, released December 3, 2026, so that Claude can find what you opened recently. The dataviz skill bundled with Claude Code was updated in that release too. It marks charts drawn from made-up values as simulated on the chart itself, and it keeps a bar's end label to one number.